A travel-planning chatbot serves many users through one shared Python client. When a traveler reports a strange itinerary, the developer struggles to tell which monitored Claude calls belonged to that chat. His workaround is a spreadsheet of timestamps.

OpenTelemetry tracing in the Anthropic Python SDK accepts a conversation ID, and it can be set for a single call. Call `client.with_options(...)` with an `open_telemetry` dict containing `conversation_id`, then chain `messages.create(...)` onto the result. The method returns a copy of the client, which suits a server where each request belongs to a different chat. It also replaces the entire `open_telemetry` option, so the dict starts with `**client.open_telemetry` to carry the existing settings along.

```python
from anthropic import Anthropic
from opentelemetry.sdk.trace import TracerProvider

provider = TracerProvider()
client = Anthropic(
    open_telemetry={"tracer_provider": provider, "traces": {"content_mode": "content"}}
)

message = client.with_options(
    open_telemetry={**client.open_telemetry, "conversation_id": "conv_42"}
).messages.create(
    model="claude-opus-5-6",
    max_tokens=1024,
    messages=[{"role": "user", "content": "Plan three days in Lisbon"}],
)
```